Grace administers Claude Code for an engineering group and has set an effort level in managed settings. A developer's agent is nevertheless running at a different level after a runtime call, and she wants to know which value wins.

The agent uses `applyFlagSettings()`, a `Query` method in the TypeScript Agent SDK. Values passed to it are written to the flag-settings layer, the tier also called programmatic options, and are merged over whatever the inline `settings` option of `query()` set at startup.

`effortLevel` is an exception to that layering. The level passed to the method replaces one that came from `--effort` or from settings, managed settings included.

```typescript
await q.applyFlagSettings({ effortLevel: "xhigh" });
```

After this call, the session's level is `xhigh` rather than the one Grace configured. The method is TypeScript-only and available only in streaming input mode.